Five decisions shape what someone sees and records in an interactive codebase map, and each gets its own control. Zoom is handled by +/−/reset buttons. Feedback on a component is typed into a textarea in a modal that opens on click. Connection types are toggled with checkboxes showing color indicators, such as Data Flow in blue, Tool Calls in green and Events in red. Layers are plain checkboxes, and the overall system view is chosen with preset buttons. This pairing comes from the code map template of the playground skill in Anthropic's Playground plugin.